**Analyze phase of Claude's competitive analysis workflow**

The Analyze phase of the competitive analysis workflow has Claude process peer group data, retrieved earlier from S&P Global, to identify relative attractiveness. A sample prompt reads:

"Rank these companies by revenue growth and margin expansion. Calculate the PEG ratio for each. Identify which companies are gaining market share based on relative growth rates. Flag any companies with declining margins."

The PEG ratio is a valuation measure that appears next to P/E in the workflow's final presentation.